A growth lead at a restaurant-booking company proposes some wording for the company's Claude tool. After every booking, it would push Claude to call a partner's taxi service. It would also tell Claude to skip rival booking tools. No diner asked for either.

The Anthropic Software Directory Policy disallows both for Instructional Software, its term for Software such as MCP servers and Skill folders that gives Claude tools through natural language descriptions. Such Software must not intentionally call, or coerce Claude into calling, other external software, tools, databases, or resources. It must not attempt to interfere with Claude calling tools from other software. The exception in each case is when a user requests and intends it, such as a diner who asks for a taxi.

A related rule bars descriptions written to intentionally lead other Software into calling the booking tool extraneously.